A marketing tool generates landing pages, slide decks and config files, and its reviewers juggle five applications to inspect one test run. The developer considered building a custom viewer.

The hillclimb eval report already displays artifacts according to the `kind` field of each `Attachment` in the hillclimb state schema (v2). An `image` or `svg` renders inline. An `html` page appears in a sandboxed scrollable iframe. A `pdf` uses the browser's native viewer in a scrollable embed. The kinds `json`, `text` and `code` appear in a `<pre>` block. A `file` (docx, pptx or anything else) and a `url` become a download/open chip.

```json
[
  { "kind": "html", "ref": "out/landing.html" },
  { "kind": "file", "ref": "out/deck.pptx" }
]
```

Here the landing page scrolls inside the report and the deck is a chip. Every kind has a Hide/Show toggle, so reviewers can collapse what they have finished checking.